When each of many small fixes is too minor to shift an eval score measurably, testing them one per round tells a developer nothing about their individual effect. If those fixes also address independent dimensions, and the goal is to fill gaps rather than learn which edit caused what, bundling them is reasonable. For these reasons, hill-climbing a Claude-powered app allows its usual rule of one change per round to be broken on purpose, in a one-shot round called a breadth pass.